Marcus is the IT administrator at a regional clinic network. Much of his week goes to account chores and settings in his team's Retool workspace, and he would rather handle them from the assistant he already has open than keep switching windows.

The Retool plugin in the Claude marketplace addresses this. According to its listing, it connects Claude directly to a user's Retool workspace. The listing describes three kinds of work: "Manage users, configure resources, and run admin operations directly from Claude Chat or Code."

Two details matter to Marcus. The connection is to his own workspace, and the listing names both Claude Chat and Code as places to work from, so he is not limited to one of them. To set it up, he goes to claude.com/marketplace/plugins/retool and follows the "Add to Claude" link.